At three in the morning a scheduled job has an agent reorganize a photo agency's image captions. Nobody is awake to answer when an action waits for permission, so the developer hard-coded "yes" to keep the batch moving.

For Claude Managed Agents, the default should point the other way: when no person is watching a run, a paused tool call should be denied. The approval logic belongs to the developer, who can either ask a person or apply a rule of their own. A Java version might read:

```java
// all names here except Result are the developer's own
boolean allow = editorOnDuty() && editorSaysYes(toolName);
var result = allow
    ? BetaManagedAgentsUserToolConfirmationEventParams.Result.ALLOW
    : BetaManagedAgentsUserToolConfirmationEventParams.Result.DENY;
```

That `result` goes into a tool confirmation, the event built with `BetaManagedAgentsUserToolConfirmationEventParams` that answers a call whose evaluated permission is `ASK`. Overnight, with no editor on duty, the check yields `DENY`.